A genealogy website has a small background job that summarizes scanned letters. It was written long ago and left alone. In December 2026 every run fails, while the site's other Claude features work. The job's configuration names `claude-sonnet-4-5-20250929`.

That model is gone from the Claude API. On November 30, 2026, Anthropic retired Claude Sonnet 4.5 there, under both of its IDs: `claude-sonnet-4-5-20250929` and `claude-sonnet-4-5`. All requests to it on the Claude API return an error, so swapping the dated ID for the short one fixes nothing.

Anthropic recommended upgrading to Claude Sonnet 5.5, so the developer points the job at that model. The November 30 retirement concerned the Claude API. If the site also calls Claude Sonnet 4.5 through another platform, the Model deprecations page lists which dates apply there.